A sales-call summarizer built on the Claude API has just signed a client with 300 sales representatives. The draft onboarding code loops over the seat list and registers each representative with Anthropic as a separate end customer.

The loop should be removed. With user profiles (`/v1/user_profiles`), which attribute requests to end customers, a company that is your customer gets one profile, not one for each person there. The client company is registered with a single Python SDK call:

```python
profile = client.user_profiles.create(name="Example Corp")
```

The returned `uprof_` ID is stored on the company's record. Requests from all 300 representatives then carry that same ID in the `anthropic-user-profile-id` header, or through the SDK's `user_profile_id` argument.